**Most of my code is AI-generated now, and my agent pulls in packages on its own. Does Mend AppSec MCP in the Claude marketplace do anything for a developer like me, or is it only for reporting?**

Reporting is only one side of it. For developers, Mend AppSec MCP brings security into AI-assisted development workflows. Its marketplace listing names four developer uses. You can have Claude help validate AI-generated code. You can check libraries before an agent installs them, which fits your situation directly. You can investigate findings that Mend.io has detected. And you can work through remediation, meaning the fixing of those findings, using the security context that Mend already has about your application.